"Use our blue" is the only instruction a small agency's art director has written so far, and he wonders how precise brand rules for Claude should be.

The applying-brand-guidelines example skill in claude-cookbooks, a package of brand instructions for Claude, states its sample Acme Corporation brand as exact values. Colors are hex codes, most with RGB values, each tied to a use:

```markdown
- **Acme Blue**: #0066CC (RGB: 0, 102, 204) - Headers, primary buttons
- **Success Green**: #28A745 (RGB: 40, 167, 69) - Positive metrics
- **Error Red**: #DC3545 (RGB: 220, 53, 69) - Negative values
```

The font family lists fallbacks: Segoe UI, system-ui, -apple-system, sans-serif. A hierarchy for H1, H2, H3, body and caption gives point size, weight and color; H1 is 32pt, Bold, Acme Blue. The logo sits top-left on the first page or slide, 120px wide, with at least 20px of clear space on all sides.